Players in Ingrid's online role-playing group type "do it once more" to Claude each time they want a fresh throw of the dice. She already shows the dice in a panel from her MCP server and would like a button there that repeats the roll.

Her panel is an MCP App, interactive UI rendered inside a Claude conversation, and such a UI can call a server tool again through the host. The MCP Apps SDK's JavaScript browser client, `App`, provides `app.callServerTool`, which takes the tool's `name` and `arguments` and returns the result to render:

```js
const app = new App({ name: "Dice View", version: "1.0.0" });
let lastArgs = { sides: 6, count: 1 };
const show = ({ structuredContent: sc }) => {
  document.getElementById("summary").textContent = "total " + sc.total;
};
app.ontoolinput = ({ arguments: args }) => { if (args) lastArgs = { ...lastArgs, ...args }; };
app.ontoolresult = show;
document.getElementById("again").onclick = async () =>
  show(await app.callServerTool({ name: "roll_dice", arguments: lastArgs }));
await app.connect();
```

Saving `lastArgs` lets the button reuse the latest sides and count.